An elevator-service company's diagnostic agent pulls long fault histories and wiring-diagram images into its Claude API conversation. Once a fault is isolated, the backend rewrites each earlier result as a single line. On models that run the preserved-thinking check, this client-side pruning rewrites earlier turns and invalidates every thinking block that comes after the rewritten turn, and Anthropic's preserved-thinking migration guide lists no workaround for it. The approach on those models shifts the work in two directions. Before a fault history or image is first sent, the backend sizes it: it trims the history to what matters and downscales the diagram. Later clearing goes through the server, with context editing (clearing old tool uses or thinking) or compaction (summarize and continue), because the check compares the conversation as sent and does not count those as edits.